**Using skills and isolation together in Claude Code**

Reusable content and isolated execution are not an either-or choice in Claude Code. To give a specialized worker particular skills from the start, define a custom subagent with its own instructions and name the skills to preload in its `skills:` field. To have a skill's instructions or workflow run in an isolated context instead of the current conversation, use `context: fork` for that skill.